A team that ships one Messages API application to several clouds may want a model whose preserved thinking support never varies. Preserved thinking is the mechanism that determines whether returned reasoning from a past turn is usable. Going through the Claude API, both Amazon Bedrock offerings (Amazon Bedrock and bedrock-runtime), Claude Platform on AWS, the two Claude Models on Google Cloud offerings, and the two Microsoft Foundry hostings, three names appear each time: Claude Haiku 5.5, Claude Opus 5.5, and Claude Sonnet 5.5.